**What exactly is a "send-to-user tool"? Is it something Claude Fable 5 has built in?**

It's a client-side tool that you define for long, asynchronous agents. It delivers a message to the user verbatim without ending the agent's turn. When Claude Fable 5 calls it, you render the input in your UI and return a simple acknowledgement as the tool result.

```json
{
  "name": "send_to_user",
  "description": "Display a message directly to the user. Use this for progress updates, partial results, or content the user must see exactly as written before the task finishes.",
  "input_schema": {
    "type": "object",
    "properties": {
      "message": {
        "type": "string",
        "description": "The content to display to the user."
      }
    },
    "required": ["message"]
  }
}
```

Tool inputs are never summarized, so the text arrives intact. Claude Fable 5 rarely calls the tool unless the system prompt tells it when to, so add that instruction as well.